**Q: I keep hearing that a single em dash can kill a PowerShell script. How can one punctuation mark break the whole file?**

The CLAUDE.md of Anthropic's anthropics/financial-services repository explains the chain. Windows PowerShell 5.1, which it describes as still the default shell on managed Windows, decodes a `.ps1` file without a BOM (byte order mark) using the machine's ANSI code page, not UTF-8. Read that way, an em dash or curly quote turns into mojibake, meaning garbled characters produced by decoding with the wrong encoding. The garbled text can contain a literal `"`. That stray quote terminates a string, and the whole script then fails to parse.